# How to unlink a bank from Personal Finance in Claude

Personal Finance is a Claude beta for Pro, Max, and Ultra plans in the US. It reads the bank, card, loan, and investment accounts you link through Plaid, a network that connects apps to banks. These steps end that access.

**Remove one bank**

1. Go to Personal Finance.
2. Open your linked accounts. On the web and Claude Desktop, click the three-dot menu ("...") at the top of the page, then "Manage linked accounts." On iOS and Android, tap the gear icon.
3. Select "Unlink" on the bank. In the iOS and Android apps, tap the bank first so that it opens.
4. Select "Unlink" a second time to confirm.

**Know what changes**

- Claude no longer reads your accounts at that bank.
- All accounts linked with that bank login go together. One account can't be unlinked by itself.
- Earlier replies remain in your chats, and in any artifacts or shared links, until you remove them.
- You can link the same bank again later.

**Check whether it's your last bank**

Unlinking your only remaining bank also resets the dashboard. Claude deletes your widgets, their settings (such as budgets), and the answers you gave during setup. The reset can't be undone.

**Remove every bank**

To stop using Personal Finance altogether, open your linked accounts as in step 2 and select "Unlink all banks." Because this removes your last bank, the permanent dashboard reset applies. You can also disconnect Claude at my.plaid.com, Plaid's own site for managing your connections.